If a chart comparing revenue growth with GDP growth and inflation needs more context, extra indicators can be added in one pass. Continuing the same Claude Cowork conversation, the user requests further measures such as unemployment rate and consumer confidence. Claude retrieves them from the economic data site FRED and revises the chart so that all four indicators appear against the company's revenue growth.